The `get` subcommand of `ant profile` is the way to look at a single profile in the Claude Platform `ant` CLI while leaving it unchanged. Profiles are the named records under which `ant` keeps each sign-in, and the `--profile` flag picks the one to inspect:

```bash
ant profile get --profile other-ws
```

Editing is a separate job that belongs to `ant profile set`.